**I assumed the admin scope only applied when I ran an admin command in `ant`. My daily `ant messages create` calls don't carry it, right?**

They do if they run on the same profile. In the Anthropic CLI, a profile's OAuth scope set rides on every token that profile mints, so a profile holding a privileged scope such as `org:admin` brings it along on ordinary inference calls too.

Split the work across two profiles: a dedicated one such as `admin` for privileged tasks, and an unprivileged one such as `default` for day-to-day inference. Choose between them per command with the `--profile` flag or the `ANTHROPIC_PROFILE` variable:

```sh
ant --profile default models list
ANTHROPIC_PROFILE=default ant models list
```